Suppose an MCP App writes its own JSON Schema and supplies tool definitions to Claude through the `onlisttools` handler. While a user has the view (the app's rendered UI) open, the handler may begin returning a different list, perhaps because an app tool was added or dropped. Each time that list changes, the view's script has to signal it. With `@modelcontextprotocol/ext-apps` at version 1.7.0 or later, the call to make is `app.sendToolListChanged()`. App tools themselves aren't available in every organization or conversation.